**Questions and answers for authors of Managed Agents clients**

These questions concern parsing objects from the beta Sessions API for Managed Agents.

*What does a content fragment look like?*
It is a `BetaManagedAgentsDeltaContent` object, marked `type: "content_delta"`. The `content` field carries a `BetaManagedAgentsTextBlock`, made of `type: "text"` and a `text` string whose minimum length is 1.

*Does a fragment need a different shape from the buffered message?*
No. The block is a partial element of the content array, typed like the element itself, so it matches what the buffered `agent.message` carries in its content.

*How does a client know whether a fragment starts an entry or continues one?*
The optional `index` number identifies the entry in the previewed event's content array. A new index means the content is inserted as that entry, and an index already present means the content is appended to the existing entry.

*Can a client assume that the async tools setting has only two variants?*
It cannot. `BetaManagedAgentsSessionAsyncTools` lists `BetaManagedAgentsSessionAsyncToolsEnabled` and `BetaManagedAgentsSessionAsyncToolsDisabled`, but it is an open union, and clients must tolerate unknown variants. The setting says whether the agent can keep working and respond to messages while its tool calls run.

*Which shapes can a session's multiagent configuration take?*
`BetaManagedAgentsSessionMultiagent` has two. `BetaManagedAgentsSessionMultiagentCoordinator` is a resolved coordinator topology with full agent definitions for each roster member. `BetaManagedAgentsSessionMultiagent20261001` is a resolved three-member configuration, copied to the session when the session is created.